**Q: I've tuned `budget_tokens` on the Messages API plenty of times. Our agent in Claude Managed Agents runs on Claude Haiku 4.5, and I assume I can raise its thinking budget the same way. What's the equivalent setting?**

There isn't one. On Claude 4.5 models, such as Claude Haiku 4.5 and Claude Opus 4.5, Claude Managed Agents uses extended thinking, the mode in which Claude thinks against a token budget. That budget is fixed, and you can't raise or lower it.

The `budget_tokens` parameter you know is part of the Messages API `thinking` field, where it is required with `type` set to `"enabled"`. An agent in Managed Agents has no `thinking` field to hold it. Only Claude 4.5 models get this fixed-budget arrangement. All other models in Managed Agents use adaptive thinking, where Claude determines whether and how much to think.